In-house counsel at a furniture maker hands over a handful of employee email addresses and asks for those people's Claude chats and projects. The developer building the collection script has emails only, and needs identifiers that Claude Enterprise queries understand.

The typical eDiscovery flow in the Compliance API runs in three steps:

1. Call List organization users for one or more organizations, with a Compliance Access Key that has `read:compliance_user_data`.
2. Filter the records against your own external records, here by `email`.
3. Feed the resulting IDs, such as `user_01WxYzAbCdEfGhJkMnPqRsTu`, into chat and project queries.

The same `user_...` IDs work in the Activity Feed's `actor_ids[]` filter and in the `user_ids[]` filters on chat and message retrieval and on the remote session list. The local session list has no user filter. Only active members are listed, so removed users will not match.